**Does `/pre-meeting` put everything it finds about a household into the doc?**

No. The `/pre-meeting` skill in Anthropic's Claude for Financial Advisors plugin tells Claude to treat all client data as confidential and to include only what is needed for the meeting being prepared. It can draw on CRM records, portfolio and custodial data, meeting notes, correspondence and a plan snapshot, but because the file carries client data it holds what this meeting needs and nothing more. While working through that data, Claude is also told to watch for milestone triggers.